# Worked Example: One Excel User's Bootstrap Response in Claude for Office

An administrator hosts a bootstrap endpoint, the HTTPS handler that the Claude for Office add-in calls for per-user configuration, following the contract in Anthropic's claude-for-msft-365-install plugin. The manifest sets `entra_sso=1` and already contains `gateway_token`.

A request arrives with `X-Claude-User-Agent: claude-excel/1.4.2`. The header says that the host is Excel (the alternatives are `word` and `powerpoint`) and that the build is 1.4.2, so the handler may choose skills and MCP servers meant for Excel. After validating the Entra token, it looks the user up by the `oid` claim, because `upn` and `preferred_username` hold an email that can change and `oid` stays stable.

The handler answers `200 OK` with `Content-Type: application/json`, the CORS header, and a flat object holding only what differs for this user:

```json
{
  "mcp_servers": [
    {
      "url": "https://internal.yourcompany.com/mcp/risk",
      "label": "Risk Dashboard",
      "headers": { "Authorization": "Bearer {{gateway_token}}" }
    }
  ],
  "skills": [
    {
      "name": "compliance-check",
      "content": "IyBDb21wbGlhbmNlIGNoZWNrCgpSZXZpZXcgdGhlIGRvY3VtZW50IGZvci4uLg=="
    }
  ]
}
```

Every top-level field is optional, and unknown keys would simply be ignored.

The add-in connects to the listed MCP server and shows it as "Risk Dashboard", its `label`. It sends the optional `headers` on every request to that server. Both `url` and header values are interpolated, so `{{gateway_token}}` is filled in by the add-in and the bootstrap endpoint never has to see the token.

The skill has a `name` and inline `content`, so it has no `url`; a skill sets one or the other. It omits the optional `description` that would appear in the skill picker. `content` is base64 of either a zip bundle (`SKILL.md` plus assets) or raw `SKILL.md` text, and the add-in detects which when it decodes the bytes.